`AsyncCallNext` and `AsyncAPIResponse` are the types for async middleware in the Anthropic Python SDK. They take the places that `CallNext` and `APIResponse` hold in middleware for the `Anthropic` client. The `AsyncAnthropic` client accepts async middleware and no other kind, so a function meant for it is declared with `async def` and awaits the call that forwards the request to the next handler:

```python
response = await call_next(request)
```